A client that receives events at an `https` callback URL can't assume they arrive in sequence, because webhook ordering in the Beta MCP Events extension is best-effort. To put those events in order, it reads the `timestamp` field that every occurrence carries. In-order arrival within a single subscription is provided by the other two delivery modes: poll, where the client asks for new events with `events/poll`, and push, where the client holds an `events/stream` request open.